The workspace update endpoint of Claude's Rate Limits API, `POST /v1/organizations/workspaces/{workspace_id}/rate_limits/{rate_limit_id}` in the Admin API, performs a partial update. Only the limiter types named in the `limits` array are touched, and every other type on the group retains whatever value it has. Clearing is harmless when nothing is stored: a `null` value for a limiter type without a workspace override leaves things as they were. The endpoint is not offered on Claude Platform on AWS.